**`status: "running"` as a string in TypeScript and Ruby**

`status: "running"` on a `tool_result` block tells Claude that a tool call has started and that a second result for the same call will follow. This is how a call becomes async on the Messages API, and the tool's definition stays unchanged. The TypeScript and Ruby SDKs both take the value as a plain string. TypeScript types the block as `Anthropic.ToolResultBlockParam`. Do not put `is_error` on the same block.

```typescript
const first: Anthropic.ToolResultBlockParam = {
  type: "tool_result",
  tool_use_id: call.id,
  content: "Started the tests of api. They are still running.",
  status: "running",
};
```